**File, bash and web tools without custom definitions**

When a managed agent on Claude Platform needs to work with files, run bash commands or use web tools, writing custom tool definitions is unnecessary. Anthropic bundles those tools together as the agent toolset, whose type is `agent_toolset_20260401`. One entry in `tools` turns it on when the agent is created with the Python SDK's beta namespace:

```python
import anthropic

client = anthropic.Anthropic()

agent = client.beta.agents.create(
    name="Line Counter",
    model="claude-opus-5",
    system="You are a helpful agent that completes small file tasks.",
    tools=[
        {"type": "agent_toolset_20260401", "default_config": {"enabled": True}}
    ],
)
```